Suppose a nightly job tags a backlog of support tickets with Claude and nobody reads the tags until the next day. No caller is waiting on an instant reply, so the job can tolerate a delay, typically under an hour and at worst a full 24 hours. In exchange for that wait, the Claude API halves the cost of all token usage. The feature that offers this arrangement is the Message Batches API, which handles Messages API requests asynchronously.